**Two `type` keys at two levels of an environment definition**

Defining a Claude Managed Agents environment in Ruby involves two separate choices. The kind of environment is written as `type: "cloud"`. The network setting is a hash one level deeper, for example `networking: {type: "limited", allow_package_managers: true, allow_mcp_servers: true}`. The `allow_` flags sit inside `networking`, beside its `type`. Both choices travel in the `config` argument of `client.beta.environments.create`, next to `name`:

```ruby
config = {
  type: "cloud",
  networking: {type: "limited", allow_package_managers: true, allow_mcp_servers: true}
}
client.beta.environments.create(name: "my-dev-env", config: config)
```